**Our app launches `claude -p`, and I'd love to show users something while marketplace plugins install. Does Claude Code report progress?**

It does when `CLAUDE_CODE_SYNC_PLUGIN_INSTALL` is set. Claude Code then emits `system/plugin_install` events in its `stream-json` output while marketplace plugins install before the first turn, and you can use them to surface install progress in your own UI.

Recognize these events by `type` set to `"system"` and `subtype` set to `"plugin_install"`. Each one also carries a `status`, a `uuid` that uniquely identifies the event, and a `session_id` naming the session it belongs to. They are startup events, so they can arrive ahead of `system/init`, the event that reports session metadata.